# Skills and instructions compared in Claude for Excel and PowerPoint

The Claude for Excel and Claude for PowerPoint add-ins have two ways to capture how a person or team works, and each does a different job.

| | Skills | Instructions |
|---|---|---|
| What they hold | A complete workflow | A persistent, app-level preference |
| How they take effect | As a one-click action | Automatically, with no additional prompting |
| How they are created | A team member saves a process as a skill | Set once; Claude can help write and edit them |
| Anthropic's examples | Running a variance analysis; composing a client deck with the firm's template | Using the firm's number formatting in Excel; keeping PowerPoint bullets to one line; flagging cells that reference hardcoded assumptions |

Skills exist for repetition. Once someone figures out the right way to carry out a task, saving it as a skill makes the process instantly repeatable. Instructions are meant for preferences that should always apply.

A skill can reach the add-ins without being rebuilt there. Any skill already set up in Claude through the desktop or web app, personal or organization-wide, works inside both add-ins out of the box. Anthropic notes that MCP (Model Context Protocol) connectors carry over in the same way.

Anthropic's starter skills for Excel and PowerPoint come preloaded and are also offered through the Financial Analysis plugin. That plugin installs itself on both add-ins, and any new skill added to it becomes usable with no further setup.